Nkechi maintains a Windows desktop app for a tutoring company, and its video sessions seem to connect but her event handlers stay silent. She wants a reference written for exactly that failure. The GitHub repository anthropics/knowledge-work-plugins has one in its `partner-built/zoom-plugin` directory, home of the Zoom plugin, a Claude plugin for planning, building and debugging Zoom integrations. The plugin helps choose the right Zoom surface, shape implementations, debug failures and find the right Zoom references without reading the whole documentation tree first. Its `video-sdk` skill includes a Windows troubleshooting guide on why Zoom Video SDK callbacks don't fire, found at `skills/video-sdk/windows/troubleshooting/windows-message-loop.md` inside the plugin. To use the plugin, she installs that directory as a local Claude plugin, whose manifest is `.claude-plugin/plugin.json`.